**Q: I assumed the calculated fields skill in Data Studio Skills - Automations.app only reviews formulas I've already written. Do I have to draft them myself?**

No, that assumption is mistaken. The Claude marketplace listing for the Data Studio Skills - Automations.app plugin says `data-studio-calculated-fields` both writes and validates calculated fields, the formula-based fields you define in Data Studio. The listing names four kinds of work it handles: KPIs (key performance indicators), weighted ratios, CASE groups, and null-aware comparisons, meaning comparisons that account for empty values. You could bring it a weighted ratio you need built from scratch, or an existing CASE grouping you want checked, and either request fits the skill's description.